After a coding agent finishes a feature for his small online bike shop, the owner-developer wants a second reader to tell him whether the code broke any of the limits he recorded for the project. The reviewer agent in Harness Loop by Thinh Le, a Claude marketplace plugin, covers that question. It owns stage 4, review, and is used after implementation. Its listing says it reviews the change set for correctness, contract fidelity, duplication, convention drift and guardrail breaches. The last item is the one he cares about. A project's facts and guardrails are recorded by running this command in the project:

```
npx @thinhledev/harness init
```

He uses the reviewer on the finished change set, then turns to the verifier agent, which owns stage 5.